**Q: I assumed I should check in the whole `.claude/hillclimb/<flow>/` folder from `/claude-api build-eval`, HTML report included. Anything to ignore?**

Yes. Under the recommended way of committing the eval, four patterns go into `.gitignore` so that derived and bulk output stays out of the repo:

```gitignore
**/traces/
report.html
state.json
trajectory/
```

The pattern `**/traces/` matches the directories of run transcripts. The `report.html` viewer is generated from the flow directory by the report builder that ships with the claude-api skill, so it can be rebuilt and doesn't need to be tracked. With these lines in place, you commit the runner, the inputs, the grader and what remains of `.claude/hillclimb/<flow>/`.